**Choosing a model for a gadget-comparison site**

Shoppers ask a consumer-electronics site's assistant about phones launched in the summer of 2026. It runs on Claude Sonnet 5, and the developer assumed a model released on June 30, 2026 would know events up to that date.

The figure to check is the reliable knowledge cutoff, the date through which a model's knowledge is most extensive and reliable. It is separate from the release date:

| Model | Reliable knowledge cutoff |
| :-- | :-- |
| Claude Sonnet 5 | January 2026 |
| Claude Fable 5.2, Claude Haiku 5.5 | June 2026 |
| Claude Opus 5.6, Claude Sonnet 5.6 | October 2026 |

Every model in the current lineup has a later cutoff than Claude Sonnet 5. For summer 2026 launches, Claude Sonnet 5.6 and Claude Opus 5.6 are the two whose cutoff falls after the period in question.